**Half price, a token count, or output in pieces**

Three common needs have a ready answer when a Claude API request carries a schema for structured outputs. To run a large volume of such requests at 50 percent off, use batch processing. To learn how many tokens are involved while skipping schema compilation, use token counting. To receive the result progressively rather than in a single response, use streaming. All three are compatible with structured outputs.